An administrator on a Claude for Teams or Claude for Enterprise plan can push many environment variables to Claude Code through server-managed settings without users seeing an approval prompt. The categories that take effect unprompted include numeric limits, budgets and timeouts; accessibility and terminal UI options; toggles for features and commands; compaction and context window controls; and model choice and behavior. Examples are `DISABLE_AUTO_COMPACT` for compaction, and `ANTHROPIC_MODEL`, `CLAUDE_CODE_EFFORT_LEVEL` and `DISABLE_PROMPT_CACHING` for the model. Although it concerns the context window, `CLAUDE_CODE_DISABLE_1M_CONTEXT` is not in this unprompted group.